Leaving `enabled` out of `settings` on `anthropic_beta_claude_tag_slack_channel`, the Anthropic Terraform provider's resource for a Claude Tag Slack channel, has an effect. Whether the attribute was never written or was later removed, Terraform clears the stored value so that it is inherited. Claude is on when nothing sets `enabled`, which means that clearing a stored `false` can turn Claude on. A channel where Claude must stay off needs the value written out.

```terraform
settings = {
  enabled = false
}
```